Whether a high-resolution screenshot is safe for Claude computer use depends on the model. Native 4K should be downscaled first even under a 3.75 MP ceiling, while 1080p and 1440p fit inside it; that ceiling belongs to Claude Opus 4.7. On the Claude 4.6 family, anything from 1920x1080 upward passes the pixel limit and gets silently downscaled, so Anthropic advises avoiding it. The advice comes from "Best practices for computer and browser use with Claude," dated May 13, 2026.